**Where `web_search` and `bash` runs appear in a trace**

Server tools like `web_search`, and Managed Agents prebuilt tools like `bash`, are executed by the Claude API, so the SDK spans in your process do not include their OpenTelemetry spans. They arrive as API spans, delivered to the OTLP endpoint you register as a Console destination (beta, Claude API only). For a Messages API request, look beneath the request's SERVER span; for a Managed Agents session, look beneath the turn span. In both places the span name follows the pattern `anthropic.tool_use <name>`.